**Structure of a service plugin in claude-tag-plugins**

Each service plugin in anthropics/claude-tag-plugins, the plugin repository for @claude (Claude Tag), follows the same structure, where `<service>` stands for the service's name:

```
<service>/
├── .claude-plugin/plugin.json   # Manifest
└── skills/<service>-api/
    ├── SKILL.md                 # How to connect and core operations
    ├── references/              # Full endpoint catalog, read on demand
    └── scripts/                 # Executable helpers (where present)
```

The manifest is `plugin.json`, and everything else sits in the skill folder. The `scripts/` folder does not appear in every plugin.